The `content` of a `compaction` block is the summary that the Claude Messages API generates under threshold compaction, the beta `compact_20260112` edit that condenses older context at a token threshold. Treat it as data for the next request: append it to the message history, and do not display it to end users. A summarization prompt can ask Claude to exclude confidential values, yet such values can still appear in the summary.